The fxmacrodata skill, part of the FXMacroData plugin for Claude, tells Claude to use FXMacroData tools for a range of currency and economic topics. These include currency pairs, foreign exchange (FX) spot rates, central-bank policy rates, CPI/inflation, GDP, jobs data and bond yields. The skill's description also names commodities, COT (Commitments of Traders) positioning, FX sessions and economic release calendars.